An IT helpdesk bot for a manufacturing company reaches Claude through Microsoft Foundry. Employees paste whole error logs into the chat, and the developer currently cuts every paste at a fixed number of lines, which discards useful detail from some logs and leaves others oversized.

Token counting suits this job, because it reports how many input tokens a message contains before the message is sent. On Microsoft Foundry it is available through the Messages API for all models, so the check works whichever Claude model the bot uses.

The developer assembles the request as usual, with system prompt, conversation and pasted log, then submits those inputs for counting along with the target model. The response gives a total in this shape:

```json
{ "input_tokens": 2188 }
```

The bot then trims the log only when that estimate exceeds the length the developer is aiming for.